An error dashboard for a genealogy letter-transcription site groups failures by the `type` field of each response, and every row simply reads "error." The developer is reading the wrong level of the JSON. When a Claude API request omits `max_tokens`, the HTTP 400 response body looks like this:

```json
{
  "type": "error",
  "error": {
    "type": "invalid_request_error",
    "message": "max_tokens: Field required"
  },
  "request_id": "req_011CSHoEeqs5C35K2UUqR7Fy"
}
```

The outer `type` only marks the body as an error. The specific type, `invalid_request_error`, and the message, `max_tokens: Field required`, are nested inside the `error` object. The `request_id` sits at the top level, beside `error` and not within it. The dashboard should group by `error.type`, display `error.message`, and record the top-level `request_id`. This particular failure is not retryable; adding `max_tokens` as a positive integer resolves it.